Two teams at a ski resort share a weather tool built on the Model Context Protocol (MCP). The dashboard team keeps messaging the server's author to ask which fields a result contains and what `area` means, and the answers live in a chat thread.

An output schema moves those answers into the tool itself. In MCP, a tool's output schema tells clients what shape of data to expect, and every `description` placed inside it explains a field to whoever reads the schema. In the Ruby MCP SDK it is declared with `output_schema`, and the weather tutorial's `get_alerts` tool describes the fields of each alert like this:

```ruby
event: { type: "string", description: "The kind of weather event" },
area: { type: "string", description: "The area the alert covers" },
severity: { type: "string", description: "How severe the event is" }
```

The types give the dashboard team the structure, and the descriptions give the meaning. The tool must then return structured content that matches what it declared.